**Claude asked to `cd` into a folder last turn. Why is my next command back in the old directory?**

*I assumed the Claude API kept the shell open for the bash tool between requests.*

The Claude API is stateless and holds no shell for you. The bash tool and the text editor tool are client-executed, which means each call follows this loop:

1. Claude returns a `tool_use` block describing the action.
2. Your code performs that action locally.
3. You send the outcome back in a `tool_result`.

Maintaining the shell session between turns is your application's job, and so is maintaining the filesystem for the text editor tool. If your handler starts a fresh shell for every call, the directory change is lost. Keep one session alive, inside an isolated environment such as a container or VM, since the commands are untrusted model output.